Ibrahim is rolling out Claude Code across a retail company. He wants the in-house plugin marketplace ready on every machine without anyone adding it by hand, and every other marketplace blocked.

No single key does both. `strictKnownMarketplaces` restricts what users may add but registers nothing, while `extraKnownMarketplaces` registers missing marketplaces. Setting both in `managed-settings.json` restricts and pre-registers for all users:

```json
{
  "strictKnownMarketplaces": [
    { "source": "github", "repo": "acme-corp/plugins" }
  ],
  "extraKnownMarketplaces": {
    "acme-tools": {
      "source": { "source": "github", "repo": "acme-corp/plugins" }
    }
  }
}
```

The two keys use different shapes. The allowlist is an array of direct source objects. The registration key is an object of named marketplaces, here `acme-tools`, each holding a nested `source` object with the same `github` details.